**Our Claude API calls go through a gateway that another company maintains, and I have a hunch that thinking blocks are failing validation. How would I track that down?**

With someone else's proxy or library in the path, compare the request it sends to the Claude API with the request your code handed it. A difference ahead of a thinking block can fail the preserved thinking prefix check, which requires that the content before a block stay as it was when Claude produced the block. Take what you find to the maintainer.

If a hunch is all you have, and Claude Code isn't available to you, capture the request bodies of one conversation. Choose one that includes a compaction or a tool change. Then compare each body with the previous one, setting aside the new turns it adds.